Rafael, a platform engineer, has pages of deployment notes and wants to turn them into reusable guidance inside a Claude Code plugin. He asks how to lay the material out and how to phrase it. The skill-development skill in Anthropic's plugin-dev toolkit gives the conventions. A skill is a `SKILL.md` file with YAML frontmatter. Content follows progressive disclosure, moving from metadata to `SKILL.md` to resources, which the toolkit says keeps Claude Code's context focused while deeper knowledge stays available when needed. The trigger description should be strong and contain specific phrases. The writing style is imperative/infinitive form and third person. Bundled resources are organized in `references/`, `examples/` and `scripts/`, which gives Rafael's longer notes, samples and helper scripts their own folders.